Emergent tested leading proprietary models and open source options for its coding agents. According to Anthropic's case study of the company, which does not name a model version, Claude proved substantially better on the dimensions that mattered most to Emergent. Instructions given once remained consistent throughout entire projects. Command execution showed high accuracy in tool-calling syntax and multi-step workflows. Claude also consistently generated full code files spanning 500+ lines without truncation.